To see which rate limits a workspace has in the Claude API, send a `GET` request to the `rate_limits` path under that workspace, putting the workspace's ID where `{workspace_id}` appears:

```
GET /v1/organizations/workspaces/{workspace_id}/rate_limits
```

This operation belongs to the beta organization endpoints, and the Claude API reference calls it List Workspace Rate Limits.